The HTML proposal report of the tres-rollup-rules skill, in the TRES Finance plugin for Claude Code, always titles its volume column `Volume (sub-tx / tx)`. The two values are the sub-transaction count and the distinct parent-transaction count validated by the rollup review, and they are always prefixed with `~`, as in `~1,240 / ~310`. The tilde sets an expectation: the ledger filters behind each candidate's "Preview matched txs" link cannot express every rule filter exactly.